**What is the debug-zoom-integration skill in the Zoom plugin actually for?**

It is for debugging broken Zoom implementations quickly, in the situation where the user has already built something and it is failing. The skill belongs to the partner-built Zoom plugin in the GitHub repository anthropics/knowledge-work-plugins, which is a Claude plugin for planning, building and debugging Zoom integrations. Its instructions live in `partner-built/zoom-plugin/skills/debug-zoom-integration/SKILL.md`. Of the plugin's three jobs, this skill covers the last one: it starts from an existing, failing integration. A person who only has an app idea is served by a different part of the plugin, the `/start` workflow, which routes an idea to the right Zoom product and build path.